**`JsonOutputFormat::new()` in the Claude Rust SDK**

`JsonOutputFormat::new()` builds the output format for a structured outputs request, in which Claude's response follows a JSON schema sent with the request. It takes the raw schema, written inline with the `json!` macro from `serde_json`. The resulting value is set on `OutputConfig::new()` through `.format()`, and the config is attached to `MessageCreateParams::builder()` with `.output_config()`.

```rust
let format = JsonOutputFormat::new(json!({
    "type": "object",
    "properties": { "name": { "type": "string" } },
    "required": ["name"],
    "additionalProperties": false,
}));

let params = MessageCreateParams::builder()
    .model(Model::ClaudeOpus5_6)
    .max_tokens(1024)
    .messages([MessageParam::user("Extract the name: John Smith wants a demo.")])
    .output_config(OutputConfig::new().format(format))
    .build();
```